**`command_name`, `command_source` and `effort` in Claude Code OpenTelemetry data**

Claude Code 2.1.117 (April 22, 2026) added `command_name` and `command_source` to OpenTelemetry `user_prompt` events for slash commands. Names of custom commands and MCP commands were redacted unless this variable was set:

```
OTEL_LOG_TOOL_DETAILS=1
```

The release also added an `effort` attribute to `cost.usage`, `token.usage`, `api_request` and `api_error`, included when the model supports effort levels.